Make, model, year, mileage and driver age are all required inputs of `get_quote`, the tool that Anthropic's Acme Insurance chatbot defines for the Claude API in Python:

```python
"required": ["make", "model", "year", "mileage", "driver_age"],
```

A customer who simply asks for a car insurance quote has supplied none of them. The prompt therefore contains a sample reply in which the assistant asks for the vehicle's make and model, the year of manufacture, the miles driven and the primary driver's age, and says the quoting tool comes once those answers arrive. That dialogue is `<example 5>` in the `EXAMPLES` string.